Beta is the only release status to expect, whichever model an agent uses and whichever supported platform it runs through. An agent on `claude-haiku-5-5` through Amazon Bedrock and one on `claude-fable-5-2` through the Claude API are both using a beta product, and the same holds for Claude Platform on AWS and Claude Models on Google Cloud (Anthropic managed). Those four are the platforms that offer Claude Managed Agents. Away from the Claude API, some features and session behavior are different.